**The order of work at the end of a hill-climb round**

First the eval runner finishes and exits; only then is the visual report refreshed. That order holds in every round of `/claude-api hillclimb`, since a runner that is still appending results leaves the round incomplete. The refresh goes hand in hand with the status table and lets the user drill into the round visually. It is performed by the report builder, a script executed with either `node` or `bun` against the flow directory, `.claude/hillclimb/<flow>/`.